**Finance pulled last quarter's average spend per request for our Claude app and multiplied it by the number of eval cases. Good enough for a budget line?**

Probably not. Numbers drawn from historical logs, or from the median size of a dataset, are routinely 2-4× away from what an eval actually costs. Past traffic doesn't reflect the mode flags your eval sets, the state of the cache during the run, how many agentic turns each case takes, or how often requests get retried.

Run a pilot first: a handful of cases through the real eval runner. Each result row records the `usage` data from the Claude API calls. Build the projection from those pilot `usage` values and from nothing else.